Put the beta in the request body and call InvokeModel: that is the route on Amazon Bedrock `bedrock-runtime` for requesting a summary while a conversation keeps going. The same capability is available, likewise in beta, on Microsoft Foundry, Claude Models on Google Cloud (Google managed), Claude Platform on AWS, Amazon Bedrock and the Claude API. The feature is background compaction, and the beta value that enables it is `compact-2026-09-04`.